Players at the table go quiet while a tabletop role-playing companion app works out what the innkeeper says next. The replies are fine when they arrive, but the pause breaks the scene. The developer ran the previous model at `xhigh` and kept that habit after moving to Claude Fable 5.

Effort is the setting that trades intelligence, latency and cost on Claude Fable 5, and this app is a case for lowering it. Two situations call for reducing effort: a task completes but takes longer than necessary, or a quicker, more interactive working style is wanted. The companion app has both.

The old habit doesn't carry over. Claude Fable 5 at lower effort still performs well and often exceeds what prior models achieved at `xhigh`. "Often" is not "always," so the developer can try `medium` or `low` on real sessions and compare the innkeeper's lines.